**So the vendor review in the commercial-legal plugin treats a startup's contract and a huge company's contract identically?**

It does not. One item on the pre-delivery quality checklist of the `vendor-agreement-review` skill, in Anthropic's commercial-legal plugin, requires that counterparty context was considered. The counterparty is the vendor on the other side of the agreement, and the checklist's example is a big company versus a startup. In its words: "Counterparty context considered (BigCo vs. startup — affects what's worth fighting over)". The stated reason is that who the vendor is affects which contract points are worth contesting.